Signature verification is the step an Inference hooks server should gain before a Claude Enterprise organization starts enforcing. Anthropic signs the `POST` requests it sends to your AI security server, the HTTPS service that returns allow or deny verdicts. A starter server that simply answers `{"action": "allow"}` never looks at those signatures, so it accepts every request it receives, unsigned ones included.